Passing a nonexistent beta through the Claude API's Python SDK fails the request, and so does passing a beta that the organization isn't allowed to use. The SDK sends the names in `betas` as the `anthropic-beta` header, which opts a request into experimental features. This call names a beta that doesn't exist:

```python
client = Anthropic()

response = client.beta.messages.create(
    model="claude-opus-5-6",
    max_tokens=1024,
    messages=[{"role": "user", "content": "Hello, Claude"}],
    betas=["invalid-beta-name"],
)
```

For either problem, the API's reply is an HTTP `400` whose error type is `invalid_request_error`.